# One case through the communications log: a timeline

The legal-clinic plugin in Anthropic's claude-for-legal GitHub repository serves law school clinics, where supervised students give free legal help. Its `/client-comms-log` skill keeps a dated, per-case record of calls, emails, texts, letters, meetings and voicemails. Several other commands in the plugin connect to that record, each at a different stage of a case.

**Opening the case.** Every new case's log begins with the intake contact, which ties the log to `/client-intake`. Because the file lists the most recent entry at the top, this first entry ends up at the bottom as the case grows.

**A letter goes out.** Once `/client-letter` has generated a letter and the letter has been sent, the skill's integration guidance is to offer to record it as an outgoing communication. The direction value for clinic-to-client contact is `out`, and `letter` is one of the listed media.

**A date comes up.** Sometimes a conversation fixes a deadline. The skill's own illustration is "client said they need to respond by Friday". In that situation Claude is instructed to offer the deadline command:

```
/deadlines --add
```

This is an offer to the student, not an automatic step.

**The semester ends.** Clinic students turn over every semester, and `/semester-handoff` produces handoff memos. For each case, the memo reads the log's `--summary` output and uses it to populate its communications-history section. That summary is a single paragraph covering the most recent contact, the total number of entries, the common medium, any open action items on the student side and any unanswered communications.